Dependencies in a restaurant-reservation backend were pinned long ago, `anthropic` among them. The team is now adding an agent that can cancel bookings through a custom tool, with a host able to refuse a cancellation. They plan to use the session tool runner of Claude Managed Agents, created in Python with `client.beta.sessions.events.tool_runner(...)` on an `AsyncAnthropic` client, which runs allowed custom tool calls and sends their results.

The pin deserves attention before launch. An older runner can run a custom tool call that was denied, so a refused cancellation could still go through. The runner should be used with the latest Python SDK:

```bash
pip install --upgrade anthropic
```

The pinned version in the project is updated to match. Refusals themselves still come from the team's event loop, which sends `user.tool_confirmation` with `"result": "deny"`, because the runner sends no confirmations.